The delete call went through without complaint, so the developer of a landscaping-quote assistant assumed that removing a few old test conversations was safe. An hour later, the job reorganizing the assistant's memory had failed.

That job was a dream, the Claude Managed Agents feature (in research preview on the Claude API) that reads a memory store and past sessions and writes a new store. A `pending` or `running` dream does not lock its inputs. The 400 guard only stops you from archiving the dream itself, so removing an input succeeds and the dream fails:

- `input_session_unavailable`: an input session was deleted after the dream was created.
- `input_memory_store_unavailable`: the input memory store was archived or deleted after the dream was created.

Here the first error applies. Hold off on deleting input sessions, and on archiving or deleting the input store, until the dream is `completed`, `failed` or `canceled`.